The Zoom Meeting SDK Web skill's invite-link helper, in the partner-built Zoom plugin of Anthropic's knowledge-work-plugins repository, also extracts the meeting password from a pasted Zoom invite link. Within the `input` listener on the `meeting_number` field, it matches the link's `pwd=` parameter with the regex `/pwd=([\d,\w]+)/`. When a match exists, the captured value is written into the element with the id `password`.

```javascript
document.getElementById('meeting_number').addEventListener('input', (e) => {
  const pwdMatch = e.target.value.match(/pwd=([\d,\w]+)/);
  if (pwdMatch) {
    document.getElementById('password').value = pwdMatch[1];
  }
});
```